**`claude auto-mode defaults` and `claude auto-mode config`**

`claude auto-mode defaults` prints, as JSON, the classifier rules for auto mode that are built into Claude Code. Its companion `claude auto-mode config` shows the same rules after your settings have been applied. The `--label <prefix>` option limits the output to rules whose label starts with the prefix, and the match ignores case. The example below requires Claude Code v2.1.208 or later.

```bash
claude auto-mode defaults --label 'Git Destructive'
```